Priya is building an onboarding tool for a recruiting agency that uses Zoom Team Chat. She wants the tool to ask a new person to become a recruiter's contact, so that nobody has to do it by hand.

The Team Chat reference in the partner-built Zoom plugin for Claude (repository anthropics/knowledge-work-plugins, `rest-api` skill) lists exactly one operation under the Zoom Team Chat API's Invitations tag, and it does this job:

```
POST /chat/users/{userId}/invitations
```

Its summary is "Send new contact invitation", and its operation ID is `sendNewContactInvitation`. The path goes after the base URL `https://api.zoom.us/v2`. Scope names are defined per operation, so the reference advises checking the Zoom API Hub operation page for the exact scopes before implementation.